**Plugin names that repeat, contain spaces or resemble Anthropic's**

Within one Claude Code marketplace, every plugin entry needs a name of its own, so this catalog is invalid:

```json
"plugins": [
  { "name": "my-plugin", "source": "./plugins/a" },
  { "name": "my-plugin", "source": "./plugins/b" }
]
```

A name with a space in it is invalid too, and kebab-case is the suggested form. Resemblance to Anthropic's plugins comes in two grades: a reserved name that passes as Anthropic's own is an Error, whereas one that only reads as Anthropic's is a Warning. These results come from `claude plugin validate`, which treats duplicates and spaces as Errors.